**Beginner question: Claude asked for a tool and I ran it. With progress updates on, how should `messages` look on my next request?**

Add two turns. The first is an assistant turn that holds Claude's whole response, with every thinking block kept. Progress updates, the short notes between tool calls, are thinking blocks, so they go back too. The second is a user turn with a `tool_result` block whose `tool_use_id` equals the `id` of the `tool_use` block. In the Anthropic Python SDK:

```python
messages.append({"role": "assistant", "content": response.content})
messages.append({
    "role": "user",
    "content": [{
        "type": "tool_result",
        "tool_use_id": tool_use_id,
        "content": result_text,
    }],
})
```

`tool_use_id` is the `id` from Claude's call, and `result_text` is your tool's output. On a supported model such as `claude-opus-5-5`, the next Messages API request again sets `thinking.display` to `"updates"` and sends the `thinking-display-updates-2026-08-18` beta.